Client-consent and engagement-letter practices are among the items Anthropic suggests lawyers review when they bring Claude into legal work. These are the lawyer's own practices, and several bar opinions address them, including ABA Formal Op. 512 (2024). That opinion, like the state and local bar opinions issued since, applies existing duties to generative AI instead of prohibiting its use. Anthropic raises the review as a consideration only; it is not legal advice, and the right answer varies by jurisdiction, client and matter.